"AI Fluency: Framework and foundations" is an open online course on Claude Academy. It teaches people how to work with AI in a way that is effective, efficient, ethical, and safe. The course is organized around the 4D framework, a set of four competencies whose names all begin with the letter D: Delegation, Description, Discernment, and Diligence. Learners who complete it should be able to apply those four competencies to their own interactions with AI.